**Reading tool arguments from a beta Claude response in C#**

Turning a tool call's arguments into C# values takes a key lookup followed by an extraction call. An integer argument named `a` is looked up and converted with `GetInt32()`, and a string argument called `name` is read with `GetString()!`. Both steps are needed because, on the beta Messages endpoint, the Anthropic C# SDK exposes the arguments as an `IReadOnlyDictionary<string, JsonElement>`. That dictionary is the `Input` property of `BetaToolUseBlock`, obtained through `TryPickToolUse`.

```csharp
foreach (BetaContentBlock block in resp.Content)
{
    if (block.TryPickToolUse(out BetaToolUseBlock? tu))
    {
        string s = tu.Input["name"].GetString()!;
        int a = tu.Input["a"].GetInt32();
    }
}
```